The integrator prompt of the Clinical Trial Forecast skill, published in Anthropic's anthropics/life-sciences repository, sets a fidelity rule for the statistics in a report section's synthesis. Its wording is "keep n/N, means, SDs, CIs exactly", where SDs are standard deviations and CIs are confidence intervals. The agent therefore carries these supporting numbers into the synthesis unchanged. The same prompt also gives the agent a short, direct prohibition: "Do not invent facts."